Only workers chosen in advance should ever receive work, and workflow runs should remain possible: that requirement takes three settings on a Claude Managed Agents (beta) coordinator of type `multiagent_20261001`. Self-defined agents must be blocked for ordinary delegation, they must be blocked again for dynamic workflows, and the permitted workers must be named. The first is done by setting `subagents.inline_agents` to `{"type": "disabled"}`. The second repeats that value for `inline_agents` under `workflows`. The third is the list in `workflows.predefined_agents`.